**I thought federation rules for the Claude API defaulted to one hour, yet the rule I made in the Console shows 600 seconds. Did I break something?**

Nothing is broken, because two different starting values exist in Workload Identity Federation. The **Connect workload** wizard in the Claude Console prefills `token_lifetime_seconds=600`, which is ten minutes. The one-hour figure you remember is the API default: a request that leaves out `token_lifetime_seconds` gets 3,600 seconds.

The wizard also prefills the OAuth scope granted on minted tokens, as `oauth_scope=workspace:developer`. You can edit both fields in the wizard when your workload calls for another scope or lifetime, and a rule accepts a lifetime from 60 to 86,400 seconds.